Set Plugin Installation Setting, an endpoint of the Claude Plugins API for Claude Enterprise organizations, changes nothing when the value written is one that the target already holds of its own. The target is the organization or an RBAC Group. The words "of its own" matter: writing the `organization` target stops a Plugin from inheriting its marketplace's default even when the value equals that default, so matching an inherited value is still a change.